A startup's first in-house lawyer is uneasy about a tool that drafts legal threats, fearing that a letter could leave before the founders agree. Near the end of the enforcement questions in the ip-legal plugin's cold-start interview (repository anthropics/claude-for-legal), he is asked to confirm approvers a second time and wonders why.

The skill gives its reason directly: "sending a C&D starts a fight." A C&D is a cease-and-desist letter, and the interview calls the letter-approval setting the single most important setting in the plugin. It has him confirm the approver for each letter type. It also states what follows from that answer: when he tells the cease-and-desist skill to draft a letter, the draft is run through the approver he named and waits for sign-off before it goes anywhere.